**Which input fields do the click, type, and key methods read, and should they return a success message for Claude?**

No message is needed. In a Python driver for the Claude computer toolset (beta), `left_click` returns `None`, and Claude reads "Clicked." Its `input.coordinate` is `[x, y]`, or `None` when the click belongs at the cursor's current position. Its `input.text` names a modifier to hold, such as `"shift"`. For `type`, `input.text` is the text to enter. For `key`, press `input.text` as many times as `input.repeat or 1` gives. Here `self.display` is your desktop wrapper:

```python
def left_click(
    self, context: BetaToolsetCallContext, input: BetaComputerLeftClickInput
) -> None:
    self.display.click(input.coordinate, input.text)

def type(self, context: BetaToolsetCallContext, input: BetaComputerTypeInput) -> None:
    self.display.type(input.text)

def key(self, context: BetaToolsetCallContext, input: BetaComputerKeyInput) -> None:
    self.display.press(input.text, input.repeat or 1)
```

With `type` or `key` enabled, the constructor requires a `confirm` callable.